Access to population-scale genomics without writing SQL, the database query language, is what one Claude marketplace listing offers. It describes that access as read-only, so queries view the data and do not modify it. The dataset behind the plugin holds more than 500,000 exome-sequenced participants, by the listing's count. The plugin described this way is Helix GenoSphere.